**In the Claude Admin API, is an "External Storage" the bucket itself or something on Anthropic's side? And when in a shutdown do I delete it?**

It lives on Anthropic's side. With Enterprise Frontier Safeguards (EFS, in beta), the External Storage is Anthropic's record of the bucket that you own. Deleting it removes that record, and the bucket stays where it is.

For an Amazon S3 bucket, the delete is step three of four, and the order matters:

1. Detach the bucket from every workspace.
2. Keep the bucket while it drains.
3. Delete the External Storage.
4. Remove Anthropic's access.

So Anthropic's access is still in place when you send the delete, and it comes off only at the end.